**Worked example: following one `get_weather` call through a Claude API stream**

Suppose a streaming Messages API request defines a `get_weather` tool with one string parameter, `city`, and the user asks about Paris. The fragment boundaries below are illustrative.

First comes `content_block_start` for a `tool_use` block, carrying `input: {}`. The client ignores that value as data. It is a stand-in that holds the block's slot in the content array.

Next come `input_json_delta` events. Assume the first has the `partial_json` text `{"city": "Pa` and the second has `ris"}`. Neither piece is parseable alone. They are strings rather than objects by design, since their role is to build up the true value piece by piece.

While they arrive, the client might print each one for the user. Displaying a fragment is a separate concern from assembling the input: a program can show the pieces live and still rely on the SDK's accumulator helper, where one exists, to produce the full result.

The block then closes. Concatenation gives `{"city": "Paris"}`, which parses into the tool's arguments.

Now assume the tool has `eager_input_streaming` set to `true`, which selects fine-grained tool streaming with no server-side validation, and the accumulated text ends up as `{"city": "Pa`. That string is incomplete JSON, so `get_weather` cannot be run. The client sends Claude a tool result describing the failure.